**How to update the plugin-structure skill**

The plugin-structure skill is one of the seven skills in plugin-dev, the Plugin Development Toolkit in anthropics/claude-plugins-official, and it advises on the architecture, directory layout and best practices of Claude Code plugins. Before editing it, know how its content is divided.

The skill manages context by progressive disclosure, which here means three layers, of which the second and third are loaded only as the task requires:

- **SKILL.md**, about 1,600 words, holds core concepts and workflows.
- **References**, about 6,000 words, hold detailed field references and patterns.
- **Examples**, about 8,000 words, hold complete working examples.

The README gives the exact length of SKILL.md as 1,619 words. In that space the file covers an overview of the directory structure, the fields of the plugin manifest (plugin.json), component organization patterns, `${CLAUDE_PLUGIN_ROOT}` usage, file naming conventions, the auto-discovery mechanism, best practices, common patterns and troubleshooting.

To update the skill, follow the five steps from its README:

1. Keep SKILL.md lean and focused on core concepts.
2. Move detailed information to references/.
3. Add new examples/ for common patterns.
4. Update the version in the SKILL.md frontmatter.
5. Ensure that all documentation uses imperative/infinitive form.

The first three steps correspond to the three layers, one step for each. The last two concern the version number and the grammatical style of the text.